Borderline materiality decisions and the negotiation of representations and warranties remain human work in the M&A diligence workflow of Anthropic's claude-for-legal corporate-legal plugin. The tool filters documents against the configured threshold and writes findings that negotiators can use, but a person decides close calls and handles the reps and warranties. These boundaries are stated for `diligence-issue-extraction`, the skill that reads a deal's data room for issues.